**A response is missing from the thread**

A developer finds that one response was never stored in a conversation's message thread. In that turn, the first model refused and the fallback model answered. On the Claude API, with the Resumable Messages beta and server-side fallback, that is the defined behavior. To continue such a response after it pauses, send the whole conversation along with its resumption token, since a message thread doesn't keep fallback model responses.